**What happens on my server when somebody adds my Zoom Team Chat bot to their account?**

Zoom sends a `bot_installed` webhook, an HTTP POST to your Bot Endpoint URL. The Team Chat webhook guide in the partner-built Zoom plugin, part of Anthropic's knowledge-work-plugins repository, shows a payload with three fields: `accountId`, `userId` and `timestamp`. The suggested use is to initialize bot state or send a welcome message. Its example handler treats that setup as optional and finishes with status 200:

```javascript
async function handleBotInstalled(payload, res) {
  console.log('Bot installed for account:', payload.accountId);
  
  // Optional: Initialize database, send welcome message
  // await initializeBotForAccount(payload.accountId);
  
  return res.status(200).json({ success: true });
}
```